# Decision guide: which Claude Agent SDK workshop tool to make real first

All 19 tools in the Claude Agent SDK workshop (anthropics/agent-sdk-workshop, written in Python) are mocks backed by static JSON, and each can be swapped for a real integration. Rewriting them all together is the approach to avoid. Choose one, confirm that it works against the live service, and only then move to the next.

The easiest way to choose is to start from a system your team already runs:

| If you use | Swap this tool |
|---|---|
| The Notion API, the Confluence API or an internal wiki search | `search_knowledge_base` |
| Salesforce, HubSpot or your own CRM | `lookup_customer` |
| Zendesk, Linear or Jira | `get_ticket` |
| The Google Calendar API or Microsoft Graph | `get_calendar` |
| Datadog, Grafana or CloudWatch | `query_metrics` |
| The Slack Web API | `send_slack_message`, only if you added that tool |

The last row carries a condition. `send_slack_message` is a candidate for the Slack Web API only in a project where you added the tool yourself.

Consider a support team that keeps its articles in Confluence, its customer records in Salesforce and its tickets in Zendesk. Three tools qualify: `search_knowledge_base`, `lookup_customer` and `get_ticket`. The team picks one, for instance `get_ticket` against Zendesk, leaves the others reading their JSON, and verifies the new integration before starting on Salesforce or Confluence. An operations team with Grafana dashboards would begin with `query_metrics` instead, and a team that wants real scheduling data from Microsoft Graph would begin with `get_calendar`.